Deleting a self-hosted environment in Claude Code cloud sessions began turning off that environment's routines right away in version 2.1.299 (October 14, 2026). Each affected routine shows the reason it was turned off. Before the change, the routines were left in place and their runs failed.